The widget-templates reference of the `build-mcp-app` skill (mcp-server-dev plugin, anthropics/claude-plugins-official) explains how an MCP app widget gets images such as carousel thumbnails. The iframe's CSP (Content Security Policy) blocks remote `img-src`, so pointing an image at an outside address does not work. The tool handler should fetch thumbnails on the server, embed them as `data:` URLs in the JSON payload, and let the widget render from those. As a fallback, the reference says to add this attribute:

```html
referrerpolicy="no-referrer"
```